**Experiment plan: a fair trial of Claude Mythos 5.2 against three cheaper models**

*Goal.* Find out whether our code-summarization job on the Claude API needs Claude Mythos 5.2, which our verified organization can use, or whether a lower-priced model is sufficient.

| Model | Input / output per MTok | Latency rating | Default effort | Knowledge cutoff |
| :-- | :-- | :-- | :-- | :-- |
| Claude Mythos 5.2 | $8 / $40 | Moderate | `high` | Jun 2026 |
| Claude Opus 5.6 | $4 / $20 | Moderate | `medium` | Oct 2026 |
| Claude Sonnet 5.6 | $2 / $10 | Fast | `medium` | Oct 2026 |
| Claude Haiku 5.5 | From $0.10 / $0.50 | Fastest | `medium` | Jun 2026 |

*Control 1: effort.* Leaving the effort parameter unset would compare `high` against `medium`. We set it explicitly in every run. Effort is how we steer adaptive thinking, where the model determines its own amount of thinking. On Claude Mythos 5.2 that mode is always on, and the manual `budget_tokens` mode (extended thinking) belongs to earlier models. All four candidates list a default effort; a model without one would not support the parameter.

*Control 2: timing.* Latency ratings only rank the current lineup. We measure real times with fixed prompts, since prompt length, output length and effort all affect them.

*Control 3: cache accounting.* Prompt cache reads are priced per model: 2.5% of base input for Claude Mythos 5.2, 5% for Claude Opus 5.6 and Sonnet 5.6, and a standard 10% for models without a lower rate.

*Closest pairing.* Claude Opus 5.6 shares the 1M context, 128K output limit and always-on adaptive thinking of Claude Mythos 5.2 at half the price.